**Giving Claude Code more than one working directory**

Work sometimes spans two folders, such as an application and a library stored elsewhere. Claude Code 1.0.18, released June 9, 2025, let users name extra working directories on the command line through a new argument called `--add-dir`. For paths written with a tilde (`~`), version 1.0.42 of July 3, 2025 added expansion support to the slash command form, `/add-dir`.